**The 24-hour and 6-hour caps on minute-level cost reports**

Six hours is the longest range allowed for a minute-by-minute Claude API cost report that is grouped by claude.ai Project (`claude_project_id`) or by a tag such as `tags.claude_project[cost_code]`. Without those groupings, the ceiling is 24 hours. Both caps apply on `GET /v1/organizations/analytics/cost` when `time_bucket_width` is `1m`, a setting that also needs an explicit `ending_at`. Get Cost By Dimension is a beta endpoint, and organizations with HIPAA readiness enabled receive a 400 error from it.

```http
GET /v1/organizations/analytics/cost?starting_at=2026-09-01T00:00:00Z&ending_at=2026-09-01T06:00:00Z&time_bucket_width=1m&group_by[]=claude_project_id
anthropic-beta: analytics-usage-cost-2026-08-24
```